Arif Siddiqui deliberately left his organization's list of suggestion marketplaces empty, expecting no plugin recommendations at all. Then a designer on his team, working in the desktop app's Code tab, asked him why Claude had just proposed a plugin to her.

The setting he left out, `pluginSuggestionMarketplaces` in Claude Code managed settings, governs suggestions that come from a marketplace's `relevance` signals. It does not decide what happens in two other places. Inside a cloud session's conversation, and in the Code tab of the desktop app, Claude is able to suggest plugins regardless of whether an administrator has set `pluginSuggestionMarketplaces`. The designer's experience is therefore expected behavior. If Arif wants those suggestions gone too, he has to turn them off separately, because omitting the marketplace list does not do it.